**A custom stream parser that loses the signature**

Parsing Claude API streams by hand carries a risk for preserved thinking: code that misses the `signature_delta` can break the chain linking each `thinking` block to the one before it. The same break follows from filtering on `type == "thinking"`, discarding unrecognized block types, skipping empty thinking blocks, or stripping and retrying without recording the strip. Dropping only the empty `thinking` field from a retained block produces a 400 rather than this diagnosis. The chain break itself is reported as kind `predecessor_missing` or `predecessor_reordered`.